When several Claude for M365 storage folders exist on a Windows PC after a Microsoft 365 update, the most recent write time tells an administrator which one holds the lost chats: its last write falls right before the history disappeared. The candidates are older-format folders ending in `.indexeddb.leveldb` and newer-format folders. Only the older format can be swapped back in. The administrator ends the restore if the folder turns out to be the newer format, named exactly `https_pivot.claude.ai_0`.